**Q: I hand-rolled a stream parser that collects Claude's thinking text, and now follow-up requests complain about a `signature`. Isn't the text all there is?**

The text is only one part. Working with Claude's thinking blocks involves the summary, the signature, and the way the blocks arrive in a stream.

The summary is the readable text you get when `display` is `"summarized"`. The signature has to travel back whole with the block. In a stream it comes through a `signature_delta` event, which your parser has probably been dropping, so build the message with the SDK's helper, which keeps that event.

The 400 error tells you what happened. ``Invalid `signature` in `thinking` block`` means the signature was cut short, changed, or sent empty. `thinking.signature: Field required` means the block was rebuilt without one. Thinking blocks can't be written by hand.